Knitting blogs run long, and a pattern-summarizing agent keeps pulling whole pages into its context, the material the model works from. It has also opened pages on an ad host that add nothing. The developer considered writing a custom downloader to trim pages and skip that host.

A single config entry covers both in Claude Managed Agents (beta header `managed-agents-2026-04-01`). In the `configs` of the `agent_toolset_20260401` toolset, the `web_fetch` entry accepts a host block and a size cap side by side, shown here in Python:

```python
{
    "name": "web_fetch",
    "blocked_domains": ["ads.example.com"],
    "max_content_tokens": 50_000,
}
```

`blocked_domains` makes `ads.example.com` unreachable for the tool. `max_content_tokens` caps how much fetched page content is included in the context and must be a positive integer. The cap applies to `web_fetch`, and this block list leaves `web_search` unaffected.